A script that reads limits from a Claude Rate Limits API list endpoint and posts them all back as workspace overrides can fail with a 400 error. The cause is that list responses may include types that the Set Workspace Rate Limits endpoint refuses, `enqueued_batch_requests` being one. Filter those out before sending. Removing overrides is less restricted: on a `batch`, `web_search`, or `model_group` group, a `null` value may be sent for any type that is settable somewhere, which covers `tool_uses_per_second`, both fast mode types, and all the model group types such as `tokens_per_day`.